A junior analyst has to build the visuals that introduce a company to readers: its story, its leaders, what it sells and who buys it. He is unsure where each set of facts lives. Task 4 (Chart Generation) of the initiating-coverage skill in Anthropic's anthropics/financial-services repository points each of five company-profile charts to a named part of the research document from Task 1, Company Research.

chart_05 Company Overview draws on Company Overview, and chart_06 Key Milestones draws on Company History. For chart_07 Org Structure, he reads Management Team. Products & Services feeds chart_08 Product Portfolio, while Customers & Go-to-Market feeds chart_09 Customer Segmentation.

All five are among the 25 required charts. Task 1 must be complete before Task 4 starts, along with Tasks 2 and 3, and the skill rules out placeholder charts when data is missing.